**`ExitPlanMode` output in the TypeScript Agent SDK**

`ExitPlanMode` returns the plan state after exiting plan mode, typed as `ExitPlanModeOutput`. Two fields are always present: `plan`, which is a string or `null`, and the boolean `isAgent`. Five more are optional: the strings `filePath` and `requestId`, and the booleans `hasTaskTool`, `planWasEdited` and `awaitingLeaderApproval`.

```typescript
type ExitPlanModeOutput = {
  plan: string | null;
  isAgent: boolean;
  filePath?: string;
  hasTaskTool?: boolean;
  planWasEdited?: boolean;
  awaitingLeaderApproval?: boolean;
  requestId?: string;
};
```